Priya runs analytics at a furniture retailer and wants Claude to have a written guide to her company's tables, metrics and vocabulary. She wonders whether such a guide has a standard shape to start from.

Anthropic's GitHub repository anthropics/knowledge-work-plugins has one. Its data plugin contains the data-context-extractor skill, and that skill has a reference file at `data/skills/data-context-extractor/references/skill-template.md`. The file's opening instruction reads: "Use this template when generating a new data analysis skill." The result is a skill specific to one company.

The template is written with bracketed stand-ins such as `[COMPANY]`, `[WAREHOUSE_TYPE]` and `[TABLE_NAME]`. It says to replace all `[PLACEHOLDER]` values, so in Priya's case each bracket gives way to the retailer's own name, warehouse type and tables.